**I record every native dialog my driver closes, so Claude can read all their messages, correct?**

Only up to three. In the beta browser toolset for the Python and TypeScript SDKs, your driver puts one entry in `state_changes` per native dialog it dismissed.

Python:

```python
anthropic.tools.browser.BetaDialogDismissed(kind=..., message=...)
```

TypeScript:

```typescript
{ type: "dialog_dismissed", kind, message }
```

The SDK writes a line for each of the first three dialogs and then gives a count of the rest. With seven dismissed, Claude reads three lines and learns that there were four more. This text sits outside the `browser_state` block. The SDK doesn't hide local paths in a dialog's message, so a path shown in one gets through.